**Avoiding a black-box company comparison**

Asking Claude to compare five companies and pick the best yields an answer whose underlying data and logic cannot be verified. To keep the work visible, a user can have Claude pull the P/E (price-to-earnings) ratios first and display them before moving to another metric. Every pause is a chance to confirm data, check the math and change methodology, which matters most when several data sources are involved or later calculations depend on earlier ones. This is the step-by-step approach.